**Citation indices in the Claude API: starting points and end values**

Citation indices locate a cited passage, and the Claude API counts them in three ways.

| Index | Document type | Counting starts at |
| --- | --- | --- |
| Character | Plain text | 0 |
| Page number | PDF | 1 |
| Content block | Custom content | 0 |

Content block indices refer to positions in the `content` list supplied in the custom content document. The end value is exclusive in all three cases, so the position named as the end is not part of the cited range.